An operations director plans to build e-scooters in a Chinese factory and sell them in Europe, and he asks whether patents could stand in the way. When non-US jurisdictions are in scope, the fto-triage skill in the ip-legal plugin of Anthropic's claude-for-legal repository has Claude state the limits of its freedom-to-operate first look:

> "This analysis uses the US claim-charting framework. A product manufactured in China and sold in the EU needs CNIPA and EP analysis, not a US claim chart. I can flag the issues a US analysis surfaces, but the infringement and validity calls require [jurisdiction]-specific review."

CNIPA is China's patent office, and EP refers to European patents. The notice is needed because patent systems differ by jurisdiction and the US chart does not transfer. The director receives flagged issues, while the decisions wait for review specific to each jurisdiction.